Port 9999 and the full-page Client View are shared by two ways of implementing the Zoom Meeting SDK for Web. A simple project with no build tools fits CDN, which pairs vanilla JS with a CDN. A traditional npm-based setup fits Local, built on React, Webpack and NPM. Modern, flexible integration calls for the third way, which runs on port 3000 with the embeddable Component View, uses React, TypeScript and Vite, and is named Components. All three approaches come from the Meeting SDK web reference in the Zoom plugin for Claude.